The `/review-fi-portfolio` command in the LSEG Financial Analytics Plugin, from Anthropic's anthropics/financial-services repository, declares its arguments in the front matter of its command file:

```
argument-hint: "<ISIN1,ISIN2,...> [scenario e.g. +100bp]"
```

The first part is a list of bond identifiers separated by commas. The second part, in square brackets, is an optional interest rate scenario, and the hint gives +100bp (a shift of 100 basis points) as its example.